Unlike Claude Sonnet 5.5, Claude Sonnet 5.6 is absent from the models that can turn off thinking on the Messages API. Thinking is the reasoning that Claude does ahead of an answer, and Claude Sonnet 5.6 always does it. A workload that currently runs with thinking off and is moving to Claude Sonnet 5.6 should begin at `low` effort.